# Reply to a help desk ticket: "My tagged chats show up as null"

Hi Priya,

Your report uses chat and session tags in the Usage and Cost Analytics API (beta header `analytics-usage-cost-2026-08-24`). These are the values reported under `tags.claude_apps`, and you asked about three things in the output.

First, your setup looks right, because most rows carry a value. Had every row been empty, I would have asked you to confirm that the request groups by `tags.claude_apps[<key>]`, that your code reads from `claude_apps` with the tag key spelled as it's stored, and that the tag is allowed on chats and sessions.

Second, the `null` rows are expected, although the tag is required in your organization. You mentioned two habits on your team that feed them. People who open incognito chats produce usage with no tag value, because every incognito chat counts as having none. People who run claude.ai Research also add to those rows: a portion of each run's cost is reported as `null`, and tagging the chat doesn't change that. Other kinds of usage land there too, so these two may not explain the whole amount.

Third, the row whose value starts with `anthropic:unknown` is a different matter. A member's Claude app sent a value that matches none of the values defined for the tag. To see whom to ask, send another request that filters by the text shown in that row and groups by `actor` where you now group by the tag. The result tells you whom to contact for the correct value.

Regards,
Daniel